**Q: The C++/CLI wrapper sample for the Zoom Video SDK works out the video strides with a simplified calculation. I assume that's the recommended approach and I can copy it as is?**

No. The production quality review in the Zoom plugin's "UI Integration Guide for Zoom Video SDK Windows", in Anthropic's knowledge-work-plugins repository, lists the simplified stride calculation in ZoomVideoSDK.Wrapper as an issue, though only a low-severity one. It recommends reading the real strides from the frame data: `data->GetYStride()` for the Y component, and `GetUStride()` and `GetVStride()` for U and V.